**Ten examples from our lead dev. Ship it as the eval?**

Keep them, but as a seed. Five to ten examples written off the top of a developer's head are a useful beginning for a Claude app's eval set, and they should not be the whole of it.

The weakness is a selection skew. People writing from memory usually produce what is salient to them, which is different from what happens frequently in real traffic. A score computed on those ten alone would mostly describe the cases that stuck in your lead's mind. Hand-written examples rank below production logs and bug reports in fidelity, so check whether either of those is available and acceptable to use.